**My coding assistant relearns the repo's conventions at the start of every single session. Is there a built-in way for Claude to keep notes for itself?**

Yes, the Claude API memory tool covers this. It gives Claude a memory file directory through which it stores and retrieves information across conversations. Claude can create, read, update and delete files there, and the files persist between sessions, so a note on naming conventions written on Monday is available on Tuesday. The tool is client-side, which means that your own implementation provides the storage behind the `/memories` directory.

One hard limit matters for a coding assistant in particular: API keys, passwords, tokens and other secrets must never be stored in memory files. A note about how the tests are organized belongs there, and a database password does not.